**MCP resources and `mime_type`**

Resources in a Model Context Protocol (MCP) server behave as read-only endpoints. They are not limited to one format: a resource can return strings, JSON, binary files or any other type of data. Each resource can carry a `mime_type`, which serves as a hint to the client about the kind of data coming back. In the MCP Python SDK, a resource that returns plain text looks like this:

```python
@mcp.resource(
    "docs://documents/{doc_id}",
    mime_type="text/plain"
)
```